Eleven companion packages in the Claude API SDKs have a relicensing point of their own, and it is the same number for all of them: 1.0.0. At that release each one leaves the MIT License for Apache 2.0, as part of the change tied to API version `2026-10-21`. Six are C# packages: `Anthropic.Aws`, `Anthropic.Bedrock`, `Anthropic.Foundry`, `Anthropic.GoogleCloud`, `Anthropic.Mcp`, and `Anthropic.Vertex`. Five are TypeScript platform packages: `@anthropic-ai/aws-sdk`, `@anthropic-ai/bedrock-sdk`, `@anthropic-ai/foundry-sdk`, `@anthropic-ai/google-cloud-sdk`, and `@anthropic-ai/vertex-sdk`.